**Decision guide: what to ask Claude next during case interview practice**

After Claude has set up a consulting practice case, the conversation can continue in several directions. The right request depends on what you want to improve.

**You solved the case one way and want to know what else would have worked.** Ask Claude for other valid approaches: "What would a different but equally strong approach look like? Show me an alternative analytical path I could have taken." Seeing a second route through the same case helps expose gaps in your methodology and adds to your analytical toolkit.

**You need to apply a particular technique when tested or under pressure.** Ask Claude to walk through that framework on your case. For a profitability tree, an analysis organized in branches and levels, ask what to calculate at each branch and which insights to look for at each level.

**You have a draft recommendation that is not final yet.** Paste it into Claude and ask three questions: whether the logic is sound, which assumptions you have not tested, and what would make the recommendation stronger. Claude can then point to logical gaps, weak conclusions or missing analysis while there is still time to fix them.

**You have been practicing only one kind of problem.** Have Claude generate other types of case. It can produce profitability, market entry, growth strategy and pricing cases, and the variety exposes you to different patterns and frameworks.